# Comparison: One Claude API Error Code, Two Ways to Detect It

The Messages API signals the monthly spend cap with the error code `enforced_spend_limit_reached`. How SDK code recognizes it depends on when it arrives.

**As an error response.** Each Claude API SDK names a class or constant after the code.

| SDK | Class or constant |
|---|---|
| Python | `anthropic.EnforcedSpendLimitReachedError` |
| TypeScript | `Anthropic.EnforcedSpendLimitReachedError` |
| Ruby | `Anthropic::EnforcedSpendLimitReachedError` |
| Java | `com.anthropic.models.EnforcedSpendLimitReachedException` |
| PHP | `Anthropic\EnforcedSpendLimitReachedException` |
| C# | `Anthropic.Models.AnthropicEnforcedSpendLimitReachedException` |
| Go | `anthropic.ErrorCodeEnforcedSpendLimitReached` |
| Rust | `ErrorCode::EnforcedSpendLimitReached` |

**As an error event.** An error event is an error delivered inside a stream that has already started. All such events reach the caller as one general type, whatever caused them, so a branch for the code's class doesn't catch them. An event can carry an error code, which the handler reads through an accessor.

| SDK | Type to catch | Code accessor |
|---|---|---|
| Python | `APIStatusError` | `error_code` |
| TypeScript | `APIError` | `errorCode` |
| Java | `SseException` | `errorCode().orElse(null)` |
| PHP | `APIStatusException` | `getErrorCode()` |
| C# | `AnthropicSseException` | `ErrorCode` |
| Go | `*anthropic.Error` | `ErrorCode()` |
| Rust | `StreamError::Event` | `error_code()` |

The value that the accessor returns is then compared with the code of interest. The usual target is the string `"enforced_spend_limit_reached"`. Three languages differ: Ruby uses the symbol `:enforced_spend_limit_reached`, while Go and Rust reuse the names from the first table, `anthropic.ErrorCodeEnforcedSpendLimitReached` and `ErrorCode::EnforcedSpendLimitReached`. A Java service, for example, catches `com.anthropic.models.EnforcedSpendLimitReachedException` for the error response, and catches `SseException` and checks `errorCode().orElse(null)` for the in-stream case. Use the latest SDK version for this handling.